The countdown marker of a task budget (Claude API beta, header `task-budgets-2026-03-13`) is placed into the conversation by the server, throughout the exchange. It tells a supported model such as claude-opus-5-6 how many tokens remain in the current agentic loop. The number changes as the model generates thinking, tool calls, and output, and it also changes as the model processes the results of tools. The model relies on this signal to pace its work and finish gracefully.